`AsyncTransport` and `ProxiesDict` could be imported from `anthropic._types` in the 0.x releases of the `anthropic` Python SDK, and `Transport` and `ProxiesTypes` could be imported from `anthropic` itself. Version 1.x removed all four re-exports. Their replacements live in `httpx2`, the maintained fork of `httpx` that 1.x uses for HTTP. Transports are typed with `httpx2.BaseTransport` or `httpx2.AsyncBaseTransport`, and a proxy is either an `httpx2.Proxy` or a plain proxy URL string.

```python
# 0.x
from anthropic import Transport, ProxiesTypes
from anthropic._types import AsyncTransport, ProxiesDict

# 1.x
from httpx2 import BaseTransport, AsyncBaseTransport, Proxy
```